Anthropic's allowlist for the remote Microsoft 365 connector records the tenant and client IDs that may call the connector service. An organization setting up the connector for Claude Desktop on 3P gets onto it by sending two values: its Directory (tenant) ID, and the Application (client) ID of the desktop client app it registered in Entra. They can be emailed to the Anthropic representative or submitted in a support ticket. Allowlisting is typically completed within two to three business days.